# Briefing: Setting Up User-Level Messaging with the Zoom Team Chat API

**Subject.** The Team Chat API is Zoom's user-level messaging interface. This briefing summarizes what the Zoom plugin for Claude, kept at `partner-built/zoom-plugin` in the `anthropics/knowledge-work-plugins` repository, prescribes for it in its team-chat environment setup guide.

**Permissions.** The developer enters four scopes by hand on the app's Scopes page:

- `chat_channel:read` lists channels.
- `chat_channel:write` creates and manages channels.
- `chat_message:read` reads messages.
- `chat_message:write` sends messages.

If scopes fail to appear, the guide points to the wrong app type. The app has to be a General App (OAuth), not a Server-to-Server OAuth app.

**Local configuration.** Four variables make up the user-level `.env` file. The redirect value shown is the local development callback.

```bash
# .env file
ZOOM_CLIENT_ID=your_client_id_here
ZOOM_CLIENT_SECRET=your_client_secret_here
ZOOM_REDIRECT_URI=http://YOUR_DEV_HOST:4000/auth/callback

PORT=4000
```

**First test.** Testing happens on the Local Test page. Clicking **Add App Now** and then **Allow** authorizes the app, and the developer lands on the OAuth redirect URL afterward. The same page offers **Preview Your App Listing Page**, which displays the app as it appears in the marketplace.

**If installation fails.** An app that can't be added lacks required configuration, according to the guide. The remedy is to finish all the steps in Basic Info and Features.